A pull request at a museum audio-guide company adds a job that fetches Claude usage per museum. Its author proposes widening the permissions of the service account that the app already uses for checking and disconnecting museums, which would avoid managing a second secret.

The reviewer should reject that shortcut. In Linked billing (Claude Platform OAuth, a Beta Service), that account is the app's operator service account, and its Workload Identity Federation rule grants `workspace:developer` by default, not `org:admin`. The account shouldn't be used to read usage, and `org:admin` shouldn't be added to it, because that scope covers the whole Admin API.

The Usage and Cost Analytics API, which reports usage for each user profile, is called with an Admin API credential instead. An OAuth access token with the `org:admin` scope qualifies, and so does an Admin API key. The reporting job should hold one of those.